A sandboxed environment is the place to try out an Agent Skill's scripts before the Skill is deployed in an enterprise. The reviewer runs them there and compares what they do and produce with the purpose and description the Skill gives. This care is warranted because files matching `*.js`, `*.sh` or `*.py` in the Skill directory get full environment access, the High-concern risk called code execution.